**Tool call transparency in the prior-auth-review-skill**

Reviewing a prior authorization request means consulting outside data. Anthropic's prior-auth-review-skill (in the anthropics/healthcare repository) does this through MCP connectors for provider verification (NPI), diagnosis codes (ICD-10) and Medicare coverage policies (CMS Coverage), and through WebFetch for CPT/HCPCS procedure codes. In Subskill 1, the intake and assessment stage, the skill directs Claude to run the NPI, ICD-10 and CMS Coverage calls in parallel for optimal performance, and to work from the actual subskill markdown file instead of executing it from memory.

Each of these lookups falls under a rule the skill marks as required. Before any MCP or WebFetch call, Claude shows a concise notification naming the connector and the data being queried. After the call, it shows a brief summary of what was found. The skill's examples are "Verifying provider credentials via NPI MCP Connector..." beforehand and "NPI MCP Connector completed successfully - Provider verified: Dr. [Name] ([Specialty])" afterward. The rule covers all four kinds of lookup: NPI, ICD-10, CMS Coverage and CPT/HCPCS validation.

Failures get their own message, which must explain what went wrong and what happens next. The skill's illustration reads: "NPI verification failed - Provider NPI not found in database. This will result in automatic DENY per policy."

According to the skill, these notifications serve several purposes. They provide an audit trail of all data sources consulted, demonstrate the thoroughness of the review, make AI decision-making transparent and explainable, and help users understand what information drives a recommendation.